Self-hosted Claude Managed Agents servers offer risk detection, a daily review in which Claude Haiku 5.5 examines agents' sessions. Once it is turned on, it alerts you to high-risk behavior and can pause risky agents automatically. It addresses a gap that permission policies leave open. A policy decides whether a tool call may run, so an agent that reads a support ticket instructing it to send your customer list to an outside address can make an allowed call with nothing stopping it. Risk detection tells you when an agent does something risky like this.